A crowded inbox needs sorting by importance, a move across the country needs a timeline, and a family of picky eaters needs a week of dinners. A student wants personalized help in a hard class, and an aspiring founder is looking for a business idea. Each of these is a task that the Claude Academy course Claude 101 recommends taking to Claude, the AI assistant made by Anthropic.